**How to write the gate function for a Resumable Messages loop in Python**

A loop that resumes paused Claude turns needs one place that decides whether resuming is possible. With Resumable Messages enabled (beta, header `resumption-2026-10-08`), every response has `stop_details`, but only some stops include a resumption token. The function below reads a response body parsed into a Python dictionary and returns a label.

```python
def route(response: dict) -> str:
    resumption = response["stop_details"].get("resumption") or {}
    if resumption.get("type") == "available":
        return "resume"
    reason = response["stop_reason"]
    if reason == "tool_use":
        return "client_tools"
    if reason == "refusal":
        return "fallback"
    if reason == "schema_enforcement_failed":
        return "discard"
    if reason in ("max_tokens", "server_timeout", "pause_turn",
                  "model_context_window_exceeded"):
        return "continue_without_token"
    return "turn_over"
```

First comes the comparison with `available`. A test for "not `unavailable`" would be wrong, since `available_on_other_model` exists and new types can be added.

The `fallback` branch skips the response's tool calls. From there, another model is able to take the refused turn over.

For `client_tools`, add the response's `content` to the turn's `assistant` message, then apply the feature's rules for tools, because earlier responses may contain tool calls as well. An application built on an SDK instead of raw JSON has SDK-specific rules to follow too.

The `discard` case is rare: drop the response and run none of its tool calls.

Finally, `continue_without_token` should lead to real handling, since a turn that lacks a token can still be continued by a separate procedure.